**Q: I've been teaching for years and always reserved sentence supports and glossaries for struggling readers. I assume the `k12-lesson-differentiation` skill for Claude puts them only in the Below handout too?**

No. In the English language arts reference of Anthropic's `k12-lesson-differentiation` skill, the Universal Design for Learning (UDL) defaults are sentence supports and a vocabulary glossary, and they go in **all three** student materials: Below, At and Above. The reference says explicitly "not Below only" and ties that requirement to rubric item O5. These features are among the defaults that Claude is told to apply silently when the teacher hasn't specified otherwise, so an above-level student's handout carries them just as a below-level student's does.